**Windows Error Reporting and Claude Desktop on 3P**

Windows Error Reporting can send Microsoft a dump of the memory of Claude Desktop on third-party (3P), and the Locked down security profile, the example configuration for maximally restricted environments, does not stop it. The upload can happen when the app crashes or stops responding on a device where Windows sends optional diagnostic data. Such a dump can hold conversation text or a credential. To prevent the upload, exclude the app from Windows Error Reporting.